"Not in our registry — check your vendor's docs" is the wording Claude is told to give, along with a statement that web search is unavailable, when it cannot look for a vendor-published MCP. That search accepts only the vendor domain or vendor docs. It sits between two other checks on a system outside the four supported connectors: the registry row before it, and afterwards the registry's access tier plus what `custom-connector` would need. The sequence belongs to Step 12 of the `onboarding` skill in the Claude for Manufacturing plugin.